Counting characters in transcripts and dividing by a guess is how a real-estate listing assistant's developer currently estimates what each memory cleanup consumed. His dashboard is written in Go, and its numbers never look trustworthy.

The cleanup is a dream in Claude Managed Agents (research preview), an asynchronous job that produces a reorganized memory store from an existing store and past sessions. The dream resource itself reports the exact token totals billed. The field is `usage`, named `Usage` in C# and Go, so his dashboard reads `Usage`. In Python the equivalent looks like this:

```python
dream = client.beta.dreams.retrieve(dream.id)
print(dream.usage.input_tokens)
```

The totals update while the dream is `running`. After a cancellation they might keep changing for a few seconds, so he polls until they stabilize when he needs the final count.